Compaction with preserved thinking is a beta capability of Claude Platform, offered on select Claude models. Compaction replaces older conversation turns with a summary block written by the API. Models with preserved thinking check earlier thinking blocks against the conversation that produced them, and when certain conditions hold, the thinking in turns kept after the compaction block stays valid. Each platform that supports the capability exposes it through the Messages API, always with beta status.